**The first host's role after an MCP tunnel setup rerun**

The first host of a Docker Compose install is where setup reruns when you correct the domain or ID of a Claude Enterprise MCP tunnel with a setup-issued server certificate, and it is updated before the others. Apply the change there. Next, on each host that you added from it, correct `.env` and store a connect token if the ID is new. Last, copy the new certificate to those hosts, which applies the change on them.